**Q: I assumed that delegating a task in Claude Cowork means I lose any say in it. I have a project where my opinion matters along the way. Is Cowork the wrong tool?**

That assumption is mistaken, because delegating in Claude Cowork does not shut you out. Cowork lets you hand complete, multi-step work to Claude, and one way of using it is to work alongside Claude. Choose that option when you want to provide input on the task, as you do with this project. The other option is to let tasks run on a schedule, which is meant for times when you want to focus on other priorities. Since your opinion matters here, work alongside Claude on this one.